A hospital scheduling vendor is trimming its tooling costs, and Oyelaran, an Owner of its Claude organization, hasn't decided how far to cut back Claude's pull request reviews. Code Review can be scaled down at several levels in **Organization settings > Claude Ship** on claude.ai. He can turn off the **Code review** switch on one repository's row, select **Off** on a GitHub organization's row, or turn off the switch under **Review** for everything. A repository can also be removed, unless its GitHub organization is covered as a whole. Billing may not stop entirely: with a repository's **Code review** switch or the switch under **Review** off, a Claude Approvals policy can still start billed reviews. Changing the policy or turning off Approvals stops those.